The subagent pattern (a nested agent loop that absorbs a bulky step and reports one line to its parent) has a prompt caching cost on the Claude API. A subagent starts from a fresh prompt prefix, and no cache is shared between it and the parent agent. What the parent has already cached does not carry over to the nested loop's requests. A developer should count this cost when deciding whether a step is worth delegating.